**Placing a library a plugin needs and one it doesn't**

Oleg, a DevOps engineer, has a plugin at `plugins/deploy-helper` in his team's Claude Code plugin marketplace, the repository whose `.claude-plugin/marketplace.json` lists the team's plugins. Two git submodules need a home: a small script library the plugin runs, and a set of test fixtures it never touches.

For a plugin in a subdirectory, Claude Code v2.1.295 or later fetches the submodules inside the plugin's directory, plus a submodule that contains the plugin's directory, when someone adds the marketplace. Location therefore controls what his teammates receive.

Oleg puts the script library inside the plugin's directory, at `plugins/deploy-helper/scripts`, so Claude Code fetches it. He keeps the fixtures outside the plugin's directory, at `fixtures/` in the repository root, so this plugin doesn't pull them into the clone.